An audit manager at a Medicare payer worries that an AI tool might invent a dollar figure and put it in front of his investigators. Before approving a pilot, he asks where each number would come from.

In the fraud-detection skill of Anthropic's anthropics/healthcare repository, the answer lies in how the work is divided. The skill screens claims against the public rulebook, namely NCCI MUE, OIG LEIE, CMS enrollment and PFS, and orchestrates a three-tier investigation. A deterministic floor, meaning detection code that runs without a model, does the detection. The model then judges and narrates on top of those results. Every dollar or rule allegation traces back to the floor, so the manager can follow an exposure amount or a cited rule to the deterministic detection that produced it rather than to the model's narrative.